Sometimes a Microsoft Purview label read never starts or never finishes although the file's content played no part, as with a timeout. The Compliance API keeps these cases apart from failures caused by the file, such as damage or an older Office format, which are reported as `"unreadable"`. For a read that was skipped or cut short for outside reasons, the `claude_file_text_extracted` activity from GET `/v1/compliance/activities` gives `purview_sensitivity_labels` the `type` value `"not_checked"`.